**Empty repository lists on a real GitHub access change**

The legacy "all" access mode gives a Claude Code agent proxy profile, a reusable access-policy bundle, every repository no matter what an explicit list contains. For that reason, an update involving "all" reports no repository names as gained or lost. Someone reading the Claude Compliance API feed (`GET /v1/compliance/activities`) can therefore meet a `github_access_changes` entry on `ccr_agent_proxy_profile_updated` whose name lists are blank even though access changed. The two fields left empty in this case are `repos_added` and `repos_removed`.